Reasoning and the final answer draw on the same token limit in a request that uses extended thinking. A limit sized only for the visible answer leaves no allowance for the tokens that Claude spends thinking, so the value should include headroom. The parameter in question is `max_tokens`, and thinking tokens count toward it. For Claude Sonnet 5.5, the Claude Cookbook's Python examples of extended thinking, both the basic request and the streaming one, use this value:

```python
max_tokens=16000
```